`app.sendMessage` messages from an MCP App to Claude are subject to length and whitespace limits. A message should have at most 8,000 characters, counted across all of its blocks, with one extra character added to the count for each block after the first. It should use no more than three consecutive line breaks and no more than 64 consecutive spaces or tabs. Claude can refuse a message that breaks any of these rules.